Pedro Tabacof, Staff Machine Learning Scientist at Intercom, credited Anthropic's engineers for the quality of the two companies' relationship. "The partnership with Anthropic was excellent because we had very good solutions engineers who shared important expertise," he noted. Anthropic's Intercom case study says the collaboration helped Intercom optimize its implementation and unlock new capabilities, including personalized answer length and tone, policy-aware responses, and sophisticated conversation analysis.